A hierarchical ticket classifier built with Claude takes two steps to construct:

1. Organize the intents (the categories of customer request) in a taxonomic tree structure.
2. Create a series of classifiers at every level of that tree.

The result makes cascading routing possible: a ticket is first placed in a broad category, and a classifier further down then refines that placement.